A ceramicist named Dele keeps a few radio stations and albums saved on his studio speakers, subscribes to a streaming service, and has built some playlists for long glazing sessions. He wonders which of these he could start by asking Claude.

According to its listing in the Claude marketplace, the Sonos plugin for Claude draws on three places. It plays music and radio from the music services a person has connected, it plays their Sonos favorites, and it plays their Sonos playlists. For Dele, that covers the streaming service, provided it is one of his connected music services, along with whatever he has saved as Sonos favorites and the playlists he keeps as Sonos playlists. He can request any of them within his conversation with Claude.